**Q: I assumed one message to Claude = one unit of my usage limit. Why do some chats eat through it so fast?**

Messages aren't all counted equally. Your Claude plan matters, and several other factors also affect your usage limits:

- how long your message is
- how large your file attachments are
- how long the current conversation has already become
- whether tools such as Research or web search are used
- which model you pick
- the effort level
- creating and using artifacts
- multi-step tasks, for example running code, creating files or browsing websites

When a chat uses up your limit faster than expected, go through this list and check which of these factors were in play.